**Deleting a project's Claude Code history early**

Saved conversations in Claude Code, stored as transcript files, eventually disappear by themselves once the retention sweep ages them out. Waiting isn't required, though. If you want a project's transcripts and the state related to them gone before the sweep reaches them, the CLI command for the job is `claude purge`.